Some Developer API keys work in a single workspace only, and Claude API requests made with them don't have to say which workspace they target. Stating it is still allowed, under one rule: the workspace named has to be the one that the key is scoped to, and no other. The header that carries this optional value is `anthropic-workspace-id`.